**Do I have to write the token exchange myself before my pipeline can call Claude's federation admin endpoints?**

Only if the pipeline uses curl. In an automated workload pointed at an `org:admin` rule through the federation environment variables, the Anthropic SDK and the `ant` CLI perform the Workload Identity Federation (WIF) exchange on their own. Unset `ANTHROPIC_API_KEY` and `ANTHROPIC_AUTH_TOKEN` there, as both take precedence over federation.

When you already hold an `org:admin` token, the SDK and CLI send it from `ANTHROPIC_AUTH_TOKEN`, provided `ANTHROPIC_API_KEY` is unset. Either way, a Python client needs no arguments:

```python
client = anthropic.Anthropic()

for service_account in client.organization.service_accounts.list():
    print(service_account.id)
```

A curl workload trades its JWT for a short-lived bearer token itself, keeps the minted token in `ANTHROPIC_AUTH_TOKEN`, and sends it in the `authorization: Bearer` header.